Lucía, a student learning to configure her tools, habitually wraps values in quotation marks. She did so in the header of a rule file and is unsure how many backslashes her expression now needs.

For the hookify plugin in anthropics/claude-plugins-official, a rule's settings sit in YAML frontmatter, the block at the top of the markdown file. The writing-hookify-rules skill flags escaping there as a pitfall. A YAML quoted string, written as `"pattern"`, requires double backslashes, so the whitespace symbol becomes `\\s`. An unquoted value such as `pattern: \s` works as-is.

These two lines express the same pattern:

```yaml
pattern: "rm\\s+-rf"
```

```yaml
pattern: rm\s+-rf
```

The skill's recommendation is to use unquoted patterns in YAML. Lucía can drop the quotation marks and write each backslash once, as in the second form.